**I've reviewed data pipeline code for years and keep flagging the same known problems. Does Anthropic show any way to have Claude catch them automatically?**

It does, in the on-demand webinar "Claude Code for Data Engineering". Among the things Anthropic says viewers will learn is how to create automated review bots with Claude. These bots encode known pain points, meaning the trouble spots a team has already identified are built into the review. The stated purpose is timing: violations are caught "at PR time," the point when a change is up as a pull request.